Finance has asked a fitness-tracker team to cut the bill for its codebase-wide bug review by about a third, without losing findings. Today Claude Opus 5.5 at `medium` effort reads every file itself.

Multiagent orchestration in Claude Managed Agents offers a route: keep Claude Opus 5.5 as orchestrator at `high` effort and let Claude Sonnet 5.5 subagents, at their default effort, each read one part. On Anthropic's defect-search benchmark, this pairing scored a mean F1 (the accuracy score) of 0.831 for $139 USD per run. That was about level with Claude Opus 5.5 alone at `medium`, 0.4 points higher with a 95% interval including zero, and 31% cheaper.

A team starting from `high` gives something up: the pairing scored 1.9 points below Claude Opus 5.5 alone at `high`, for 41% less. It beat Claude Sonnet 5.5 alone by 7.1 points.